# Troubleshooting: Claude Desktop still applies the MCP allowlist after you set `"off"`

**Symptom.** You deployed the managed setting below, yet Claude Desktop keeps checking the MCP servers that users add against your `allowedMcpServers` list.

```json
{
  "desktopMcpServersListScope": "off"
}
```

**Expected behavior.** `desktopMcpServersListScope` is a managed-only string that selects where the desktop app compares user-added MCP servers with the managed `allowedMcpServers` and `deniedMcpServers` lists. With `"off"`, local Code tab sessions check the denylist alone. With `"code"`, which is also what an unset key counts as, those sessions check both lists. The value `"off"` therefore never removes the denylist check in the Code tab.

**Check the version.** Claude Desktop must be v6.28899.2 or later for the key to work.

**Check where `"off"` is set.** It belongs in server-managed settings or in an MDM (device management) or OS-level policy. A managed settings file is suitable only on a device that has no MDM or OS-level policy and no Claude Code value in the Windows HKCU registry. In any other location, Claude Desktop can read `"off"` as `"all"`, the widest value, which checks both lists.

**Check `managedSourcesBehavior`.** If any managed source sets it to `"merge"`, Claude Desktop can likewise read `"off"` as `"all"`.

**Check consistency across sources.** Each managed source that contains your allow and deny lists needs the key with the same value. The one exception is a Claude apps gateway policy, which shouldn't carry it. Remove the key from every source that has no lists.